Ingrid manages the brand at a coffee roaster, and she has inherited several Amazon display campaigns from a predecessor. She wants to understand how they are doing and collect ideas to test, with the live campaigns left untouched for now.

Her case suits `amazon-ads-display-review`, one of 12 skills in Amazon Ads Optimizer – Automations.app, a plugin found in the Claude marketplace on claude.com. Its listing says that the skill reviews Amazon display campaigns by goal, audience and attribution, where attribution is how results are credited to ads. The skill also suggests optimization tests that are non-mutating, meaning they alter nothing, which answers her wish to leave things as they stand. Ingrid selects "Add to Claude" on the plugin's marketplace page and uses the skill to review the inherited campaigns.